A passport, a driving license or a national ID card are examples of documents that can show a Claude user is 18 or over. Which IDs are accepted depends on the country and on the provider, and Yoti has a full list of its supported documents. Photographing the document and uploading the photo from a device is the ID verification method, one of several options whose availability may vary.